**Q: I assumed Claude's memory tool was a hosted store that Anthropic runs and I can't touch. Is that how it works?**

No, the memory tool (`memory_20250818`) is implemented client-side, and that design gives you, the developer, full control. It is a file-based system: memories are files kept under the `/memories` directory. In the Python examples of the Claude Cookbook notebook "Memory & context management with Claude Sonnet 4.6" (published May 22, 2025), a conversation loop calls Claude's API with the memory tool enabled, executes the memory operations that Claude requests as tool uses, and continues until Claude stops using tools. The memory operations therefore run in your own code, against the files in `/memories`.